# Configuration review: a third-party Claude Desktop profile before v5.1231.0

An administrator of a third-party (3P) Claude Desktop deployment submitted a device profile ahead of v5.1231.0 (2026-11-10). The reviewer left four comments.

**Draft: `inferenceModels` lists `claude-opus-5`, and users are expected to reach `claude-opus-5-5` as well.**
This version changed each model ID to allow only the version it names, so `claude-opus-5` stopped covering `claude-opus-5-5`. Add the second ID. On the Claude API, a list holding only retired Opus 4 or 4.1 models also stopped starting sessions, so any such list needs a current model.

**Draft: a local server in `managedMcpServers` has no `command` of its own, and its `platformOverrides` names `win32` and `darwin`, each with a `command`.**
The release made this valid when `platformOverrides` names only `win32`, `darwin` or `linux` and each has a `command`. This server would run only on Windows and macOS. Update every device first, because older versions drop the server, and they block plugins' MCP tools if the drop empties the list.

**Draft: the credential helper reads a file by a relative path.**
Replace it with the full path. Credential, client-secret, headers and environment helpers set in managed configuration were changed to start in `/` on macOS and Linux and in `System32` on Windows.

**Draft: `organizationAnnouncement` has text but no `id`.**
This new setting shows a message from the organization, as a start-screen card or a dialog, which each person can close. Without an `id`, any change to the text shows it again. With an `id`, changing the `id` does. All devices should be updated before it goes into a device profile.